An automation engineer has built several small AI agents, each good at one job, and wishes he could plug them together into one larger process. He asks whether his integration vendor has planned for that.

Workato described such a plan in Anthropic's case study about its use of Claude. Its roadmap included enabling Workato's own AI agents, called Genies, to do two things: consume MCP servers, the connections that give AI access to business systems, and be exposed as MCP servers themselves. The stated aim was composable architectures in which specialized agents become building blocks for complex workflows. The case study presented this under Workato's future plans for expanding how Claude and other AI agents interact with its platform, so it was a roadmap item at the time and not a delivered feature.